**Drawing on shared content in the Zoom Meeting SDK: what's the entry point, and is it different with a Custom UI?**

The feature is called annotation, and the Zoom plugin's guide in Anthropic's knowledge-work-plugins repository lists it as Windows-only. Its entry point is `GetAnnotationController()`, called on `IMeetingService`, the meeting service at the top of the SDK's object tree. Custom UI annotations take one more step: on the annotation controller, call `GetCustomizedAnnotationController()`. The full Custom UI path is `IMeetingService` → `GetAnnotationController()` → `GetCustomizedAnnotationController()`, while the standard path stops after the first getter.